How many test runs does it take to score every current Claude Opus model on chess commentary? The developer of a game-annotation site asks this while planning a weekend of comparisons, with three Opus names written down from memory.

The answer is six runs per test set. Opus is the largest family among current Claude models, and six aliases (the recommended identifiers for the Claude API) have the status Active:

```python
OPUS_MODELS = [
    "claude-opus-5-6",
    "claude-opus-5-5",
    "claude-opus-5",
    "claude-opus-4-8",
    "claude-opus-4-7",
    "claude-opus-4-6",
]
```

Size limits will not skew the comparison. Each of the six has a 1M-token context window and a 128K max output, so the same limits apply in every run. The list has gaps in its numbering, and only these exact strings should be used. Filling the gaps with guessed versions causes API errors.